# Zoom Virtual Agent Integrations: Layers and Stages

The Zoom plugin is a partner-built Claude plugin in the GitHub repository anthropics/knowledge-work-plugins, made for planning, building and debugging Zoom integrations. Among its skills is one called virtual-agent, and that skill includes a reference titled "Architecture and Lifecycle." The reference describes a Zoom Virtual Agent integration in two ways: as a stack of layers and as a sequence of steps.

## The layers

According to the skill, the architecture begins with the host app, meaning the web or mobile application in which the integration is embedded. The host app connects to the Zoom Campaign SDK, whose file is `zcc-sdk.js`. After the SDK comes campaign or entry routing, and after routing comes bot conversation state.

Two further layers follow, both marked optional. One is a native bridge for Android/iOS. The other is backend automation, which combines OAuth with REST knowledge base (KB) APIs.

## The stages

The lifecycle in the skill has seven steps. Work starts with provisioning the bot flow and the campaign/entry configuration. The SDK snippet is then embedded and supplied with runtime config. In the third step the app waits for readiness and registers its event callbacks, and in the fourth it starts or shows the engagement. Reacting to events is the fifth step. The sixth applies to mobile wrappers, which forward bridge events. The last step ends the session and detaches the handlers.

Several steps touch the layers directly. Provisioning covers the campaign/entry configuration and the bot flow, embedding brings in the Zoom Campaign SDK, and forwarding bridge events concerns the optional native bridge on Android and iOS.